A landscaping contractor named Teo approved a batch of supplier bills on Monday so they would show up in his books. On Tuesday he wondered whether that yes had also committed him to paying them.

It had not. The ap-processor skill in Anthropic's Small Business plugin treats these as two separate approvals, each with its own question. The first is the coding gate, which covers recording coded bills in the books as unpaid. The skill's example reads: "Stage 19 bills totaling USD 41,208 as unpaid bills in QuickBooks?" The second is the payment gate, which covers paying specific bills out of an account on a given day: "Pay these 11 bills, USD 22,140 out of the operating account on Thursday?"

Teo's Monday answer settled only the first question. The decision about which bills to pay, from which account and when, still needs a separate yes from him.